**Linked billing and HIPAA, FERPA, or CMEK requirements**

Linked billing, which lets a platform's customers link their Claude Console organization so that Anthropic bills them directly, is not available during the beta to customers with HIPAA, FERPA, or CMEK requirements. Platforms should not link customers who need that coverage. The reason is where the work happens: linked requests run in the platform's organization, and only the billing goes to the customer's organization.